Systems that let a team replace one cryptographic algorithm with another without major rework are a good idea, in the judgment of Anthropic's Michael Moore. Writing about post-quantum migration on December 18, 2026, in "Seven security projects for defenders to start now," he directed readers who want to know how to approach that transition to NIST's paper on crypto agility.